Custom tools served from your worker let a Claude Managed Agents session in a self-hosted sandbox (beta) call tools that you supply. The worker is the process on your infrastructure that runs the session's tool calls. What it serves can include tools from an MCP server inside your network, wrapped as custom tools, next to other tools of your own. Wrapping the server this way lets you skip an MCP tunnel, the mechanism that controls how Anthropic reaches MCP servers in your network.